**Can I turn on Claude citations for only some documents in a request?**

*I send three documents. Only two should be citable, so I planned to enable citations on those and leave the third alone. Fine?*

That won't work. A Claude Messages API request can't mix documents that have citations enabled with documents that don't. The citations feature, which returns supporting passages for Claude's claims, is switched on per document, and every document in the request needs `citations.enabled=true`. In the Anthropic Python SDK, each of your three `document` blocks carries the setting like this one:

```python
{
    "type": "document",
    "source": {
        "type": "text",
        "media_type": "text/plain",
        "data": "The grass is green. The sky is blue.",
    },
    "citations": {"enabled": True},
}
```

For descriptive metadata that shouldn't be cited, a document's optional `context` field is passed to the model but not used toward cited content.